**Q: How do I see everything Claude Tag can use in a given Slack channel, including the stuff it gets from higher up?**

Open the channel's page from the **Channels** tab at `claude.ai/admin-settings/claude-tag` and read its **Claude's access** table. The table lists every connector, plugin, skill, and repository that reaches the channel, inherited items included. A bundle (a group of access items from the **Bundles** tab) that reaches the channel gets its own row, and the items it brings appear beneath it. The **Inheritance** column tells you where each bundle comes from, and it does the same for each item outside a bundle. Workspace pages and the **Slack** page have the table too.